A media company's reporting job has been reading Claude's Slack channel settings without trouble. The team extends it to update a setting, and the new call returns `403` with the code `api_key_scope_missing`:

```text
the API key lacks the scope this request needs: `read:claude_tag` for a read, `write:claude_tag` for a change
```

In the Claude Tag API, a scope is a permission on the key, and this code means the key lacks the one that the endpoint requires. Reads need `read:claude_tag`. Changes need `write:claude_tag`, which is the scope this update calls for. The team switches the job to a key with the right Claude Tag scopes.

The Claude Tag API is a beta limited to Claude Enterprise organizations, and it is called with the header `anthropic-beta: experimental-claude-tag-2026-10-21`.